**A green check that hid an unverifiable skill**

Diego reviews pipeline logs for an education platform. The job that checks the skills on its MCP (Model Context Protocol) server passed, yet one report calls a skill unverifiable. He wants that case to block the merge.

The job uses the MCP Inspector CLI's `--verify` flag, which runs the SEP-2640 conformance, digest and frontmatter checks. With `--verify` alone, a skill that advertises no digests is reported as unverifiable and the run exits `0`. Adding `--require-digests`, which is used together with `--verify`, makes the run exit `9` for such a skill:

```bash
mcp-inspector --cli <server> --method skills/list --verify --require-digests
```

The placeholder `<server>` is the target, for example `--config ./mcp.json --server myserver`. Code `9` is distinct from code `7`, which `--verify` uses for a conformance, digest or size violation.